Between appointments, a dog groomer wonders whether a report on customer feedback would get to the point or bury her in detail. The example report for the review-reputation skill, part of Anthropic's small-business plugin, shows the layout using a sample business, Okonkwo Mechanical. It runs in this order:

1. A headline rating for a 90-day window, compared with the prior 90 days
2. Sources pulled
3. Themes
4. Reviews needing a response
5. Quiet customers, meaning those whose gap since their last job exceeds their usual rhythm
6. "Do these three things this week"

The headline in the example reads "Google rating: 4.3 (34 reviews), down from 4.6 in the prior 90 days." She would meet the number first, the evidence next, and the week's actions last.